**My nightly job detects new plugins by passing last night's timestamp as `created_at[gt]`. That catches everything, right?**

It can miss some. With `GET /v1/organizations/plugins` in the Plugins API (Claude Enterprise organizations only), a plugin might show up in the list carrying a `created_at` value that is older than your previous run. A `created_at[gt]` filter set to the time of that run would exclude the plugin, even though your job has never seen it.

The dependable method is to compare IDs. Fetch the full list on each run and save the `id` values. Any `id` in today's full list that was absent from the earlier list is a plugin that is new to your inventory.